`messages[n].role == "developer"` identifies a developer message in a Chat Completions request, and Claude's OpenAI SDK compatibility layer processes it exactly as it processes a `system` message. Its `content` is fully supported but hoisted, meaning it moves to the beginning of the conversation and becomes part of the initial system message. Its `name` field is ignored. The same two rules apply to messages whose role is `system`.